Before a quarterly review, a product manager at a travel booking company must show whether the company's listed Claude integration is gaining users or slipping behind others in the listing. A single snapshot would not settle it, since leadership wants to see the trend.

The adoption part of Claude's connector dashboard, announced in public beta on June 8, 2026, fits this question. For a connector published in the Claude directory, it shows three measures over time: active users, total tool calls, and directory rank. A tool call is one use of a tool that the connector offers. Active users tell the manager how many people use the connector, total tool calls show the volume of use, and directory rank shows its position in the directory. The dashboard sits on the Submissions page and needs Admin or Owner access on a Team or Enterprise plan.